At-Risk Renewal is an AI teammate, Asana's term for its AI agents, built in Asana by the company's customer experience organization. It reads every at-risk renewal task across the global portfolio, including each customer success manager's updates, status notes and comments. From these it generates a structured daily digest organized into three buckets: positive momentum, negative momentum and recommended follow-ups. Anthropic described the agent in a September 29, 2026 article on Asana's human-agent teams.